Cost Optimization, a page in the Claude Platform docs, gathers material on spending: measured cost levers, savings from caching and from batches, cost-per-task comparisons across effort levels and models, budget controls, and guidance on using multiple models. It has a time-related topic too, namely how to tell the model that time matters and how to show it the elapsed time. The page is served at `https://platform.claude.com/docs/en/about-claude/models/optimizing-for-cost-and-intelligence.md`.